A human reviewer who only rubber-stamps AI output gets a distinct rating, "Nominally (rubber-stamp risk)", which sits between "Always" and "No" for human in the loop. The assessment then notes how a human can override, whether affected parties can appeal or seek correction, and who the named owner is. On accuracy, it marks the error rate known, estimated or untested, states whether errors are surfaced, logged and corrected, and reports whether bias testing took place. These fields belong to the default AI impact assessment template of aia-generation, a skill in the ai-governance-legal plugin from anthropics/claude-for-legal.